A help desk lead at a Claude Enterprise organization publishes a list of connectors that employees can't ask for in claude.ai. One entry still has its title, but its summary and link have vanished. The list is fed by the beta List Connector Request Blocks endpoint, `GET /v1/organizations/connector_request_blocks`, called with `anthropic-beta: ce-connectors-2026-09-16`, and this pattern is consistent with delisting. In a block's `directory_connector`, `description` is the listing's one-line description and `directory_url` is its page in the connector directory on claude.ai. Each is null once the connector is delisted, and also when the listing gives no description or has no page yet. The `name` field, the display name members see, behaves differently: after delisting it holds the name the directory last gave the connector, or null.